Switching settings in the middle of a Claude Code conversation can raise token cost, since a new model or a new effort level can break the prompt cache that holds the already processed history. The remedy in Lydia Hallie's "Maximizing the value of your Claude Code sessions" (August 14, 2026) is to choose both before beginning. Last session's picks carry over as defaults, so a quick check at the start reveals them: run `/model` and `/effort` once.